**Fields in the Update Work Item response**

*Writing a parser. What does the JSON look like?*

The Claude API's beta Update Work Item endpoint (`POST /v1/environments/{environment_id}/work/{work_id}`) returns a `BetaSelfHostedWork` object, a unit of work in a self-hosted environment. Here is the example 200 response, with placeholder values:

```json
{
  "id": "id",
  "acknowledged_at": "acknowledged_at",
  "created_at": "created_at",
  "data": {
    "id": "id",
    "type": "session"
  },
  "environment_id": "environment_id",
  "latest_heartbeat_at": "latest_heartbeat_at",
  "metadata": {
    "foo": "string"
  },
  "secret": "secret",
  "started_at": "started_at",
  "state": "queued",
  "stop_requested_at": "stop_requested_at",
  "stopped_at": "stopped_at",
  "type": "work"
}
```

Watch the two `type` fields: the top-level one is `"work"`, while `data.type` is `"session"` and `data` has its own `id`. The value `"queued"` is the example's `state`. Six fields end in `_at`: `created_at`, `acknowledged_at`, `started_at`, `latest_heartbeat_at`, `stop_requested_at` and `stopped_at`.